The pptx skill in Anthropic's anthropics/skills repository tells Claude, when it builds PowerPoint decks, that every slide needs a visual element: an image, a chart, an icon or a shape. Its reason is that text-only slides are forgettable. The skill lists four layout options: two-column, with text on the left and an illustration on the right; icon + text rows; a 2x2 or 2x3 grid; and a half-bleed image, filling the left or right side, with content overlay.